**`messageAccumulator.accumulate(event).contentBlockDelta()` in an async lambda**

This expression opens the `subscribe()` lambda when an asynchronous Claude API stream in the Anthropic Java SDK is accumulated into a `Message`. The async form has no `peek()` step. The `MessageAccumulator` is called inside the lambda, and `.contentBlockDelta()` attaches straight to the `accumulate(event)` call. Reading `message()` comes last, after `.onCompleteFuture().join()` has waited for the stream to end. In the code, `createParams` is a `MessageCreateParams`.

```java
MessageAccumulator messageAccumulator = MessageAccumulator.create();

client.async().messages()
    .createStreaming(createParams)
    .subscribe(event -> messageAccumulator.accumulate(event).contentBlockDelta().stream()
        .flatMap(deltaEvent -> deltaEvent.delta().text().stream())
        .forEach(textDelta -> IO.print(textDelta.text())))
    .onCompleteFuture()
    .join();

Message message = messageAccumulator.message();
```